`allowManagedPermissionRulesOnly` is one of the permission settings in Claude Code. Its effect is to limit which permission rules from developers' settings apply. The key has the `Managed` scope, so it goes in the settings that an organization deploys; it does not belong in `~/.claude/settings.json`, `.claude/settings.json` or `.claude/settings.local.json`.